**Is there a Claude plugin that helps me see how my brand shows up in AI search?**

Yes. AI Search Visibility by Markifact is a plugin listed in the Claude marketplace, and its stated purpose is to measure and improve AI search visibility in Claude. AI search visibility here refers to how a brand appears when AI assistants and AI search features answer questions about it. Markifact's listing describes the tool as its AI Search Visibility MCP and names three jobs for it: checking how ChatGPT, Gemini, Perplexity, Claude and Google AI Mode answer about your brand, tracking AI citations and AI crawlers with Microsoft Clarity, and reporting AI Overviews and AI Mode clicks from Search Console.